`(m.max_input_tokens or 0) >= 200_000` is a Python test that passes for Claude models with a context window of at least 200,000 tokens. It is applied to each model `m` from `client.models.list()`, the Anthropic Python SDK's list call for the Claude Models API, where `max_input_tokens` is the context window. A capability test can be joined to it with `and`, here for adaptive thinking:

```python
[m for m in client.models.list()
 if m.capabilities and m.capabilities.thinking.types.adaptive.supported
 and (m.max_input_tokens or 0) >= 200_000]
```